**Reusing one browser across several runs (Anthropic Python SDK)**

A single browser toolset driver can stay open for more than one run, because the beta tool runner leaves it open when it finishes. You close it yourself, for instance by opening it as a context manager. In this example the driver class, URL policy and `backend` are code you wrote:

```py
from anthropic import Anthropic
from my_browser import MyBrowser, example_policy

client = Anthropic()
with MyBrowser(backend, url_policy=example_policy(["example.com", "iana.org"])) as browser:
    for task in ["Read the heading on example.com.", "Read the heading on iana.org."]:
        runner = client.beta.messages.tool_runner(
            model="claude-sonnet-5-6",
            max_tokens=1024,
            tools=[browser],
            messages=[{"role": "user", "content": task}],
        )
        for message in runner:
            print(message)
```

Each run is a `tool_runner` call with the instance passed in `tools`.